# Design note: a transcript store for a TypeScript Agent SDK application

**Purpose.** The store consumes everything that a query from `@anthropic-ai/claude-agent-sdk` returns and keeps a view that stays correct through replacements, subagent resumes and restarts.

**Input type.** The entry point accepts `SDKMessage`, the union of all messages a query can return, and routes its members into groups:

* Conversation: `SDKUserMessage`, `SDKAssistantMessage`, `SDKPartialAssistantMessage`, `SDKResultMessage`
* Session: `SDKSystemMessage`, `SDKCompactBoundaryMessage`
* Hooks: `SDKHookStartedMessage`, `SDKHookProgressMessage`, `SDKHookResponseMessage`
* Tasks: `SDKTaskStartedMessage`, `SDKTaskProgressMessage`, `SDKTaskUpdatedMessage`, `SDKTaskNotificationMessage`
* Notices: `SDKRateLimitEvent`, `SDKAPIRetryMessage`, `SDKPermissionDeniedMessage`

The grouping is our own, and the union has further members, so a default branch logs whatever isn't routed.

**Decision 1: the view allows deletion.** An assistant message can arrive with `supersedes`, which holds the UUIDs of earlier messages it replaces. Those entries must leave the display at that moment, so an append-only view was rejected.

**Decision 2: subagent messages join task events on `agent_id`.** The rejected option paired a message's `parent_tool_use_id` with a task event's `tool_use_id`. That pairing fails once a tool call resumes the subagent: the events then report the resuming call's `tool_use_id`, while the messages still point at the call that originally started the subagent. The `agent_id` on a message equals the events' `task_id`, and using it sets our minimum at Agent SDK v0.3.292.

**Decision 3: turn fields are optional.** Claude Code puts `user_message_uuid` and `user_message_uuids` on a turn's first assistant message, and only under certain conditions, so the store never requires them. When a turn picks up one that a restart interrupted, the assistant messages that have those fields include `resume_reason` as well, and the store saves it with them.